Modular agents can scale organically, according to Anthropic's guide "Building effective AI agents," and this holds particularly for those built on frameworks like LangGraph or Mastra. As new AI capabilities emerge, a componentized architecture offers natural integration points, so no system-wide refactoring is needed. New tools are easy to add to a modular agent framework. An update to the central configuration rolls out enhanced prompting techniques across all agents.